Daniel is building an internal form through which team leads at his bank request a new group in the company's Claude Enterprise tenant. He has sketched five input boxes and wonders which ones the backend call needs and how long the text may be.

One box is enough. The Create RBAC Group endpoint of the Claude API, `POST /v1/organizations/rbac_groups`, takes a single body parameter: `name`. It is a string that names the RBAC (role-based access control) Group, with a minimum length of 1 and a maximum of 255 characters.

```json
{
  "name": "Engineering"
}
```

Daniel's form should refuse an empty entry and cap the input at 255 characters, so that every submitted name stays within the limits. The endpoint is in beta and is available to Claude Enterprise organizations only.